# Launch checklist: hallucination safeguards for a Claude API research tool

This list is for a team about to ship a tool in which Claude answers questions over market reports. Claude, like any advanced language model, can occasionally hallucinate, producing statements that are false or that don't match the context it was given.

- [ ] **Every claim carries a citation.** The prompt asks Claude to give quotes and sources for each claim. This basic strategy makes a response auditable, because a reviewer can trace any sentence back to its support.

- [ ] **Sample questions went through Best-of-N verification.** The identical prompt was sent multiple times and the outputs were laid next to each other. Points on which the runs disagree are logged as possible hallucinations.

- [ ] **A follow-up request exists for iterative refinement.** The tool can pass Claude's output back as the input to a second prompt that asks Claude to verify or expand on what it said earlier, a step that can catch and correct inconsistencies.

- [ ] **The team knows how to inspect a bad answer.** For chain-of-thought verification, use thinking with `display: "summarized"`, then read the summarized reasoning in the `thinking` blocks when an answer looks wrong. A flawed assumption or a logical slip can show up there.

- [ ] **Critical information has a named validator.** The four items above lower hallucinations significantly, and none of them, alone or together, removes the risk entirely. Anything critical is always validated, with particular care where a high-stakes decision depends on the answer.

Best-of-N verification and iterative refinement each involve more than one request, while citations are requested within a single prompt.